The Platform Zero Data Retention terms cover a company offering zero data retention (ZDR) on Claude to its own customers. On any cloud platform, the company should contact its Anthropic account team before accepting them, since the team might need to set up access. ZDR shouldn't be assumed to be on there until the team confirms it. On Claude Models on Google Cloud (Google managed), acceptance can also give ZDR to a whole linked Google Cloud project.